A systems administrator at an architecture firm copies Zoom design reviews to S3 but wants the Zoom copies to stay for a week before they are cleared out. He would also like the job to skip anything that it has already removed.

The `cleanupOldRecordings` function in the Recording Download Pipeline example, from the partner-built Zoom plugin in anthropics/knowledge-work-plugins, works this way. It queries the database for recordings archived more than 7 days ago that still have `deleted_from_zoom: false`. For each one it calls `deleteZoomRecording`, the guide's function that sends the meeting's recordings to Zoom's trash through the API. It then sets `deleted_from_zoom: true` on the record, which excludes that recording from the next query.

```javascript
async function cleanupOldRecordings() {
  const archivedRecordings = await db.recordings.findAll({
    where: {
      archived_at: { $lt: new Date(Date.now() - 7 * 24 * 60 * 60 * 1000) },
      deleted_from_zoom: false
    }
  });

  for (const recording of archivedRecordings) {
    await deleteZoomRecording(recording.meeting_uuid);
    await db.recordings.update(
      { deleted_from_zoom: true },
      { where: { meeting_uuid: recording.meeting_uuid }}
    );
  }
}
```